**Q: As the engineer, do I sit and wait for our Owner to finish in the admin settings before I touch a compromised MCP tunnel?**

**A:** No, the two of you start together. In a Claude Enterprise MCP tunnel compromise, an Owner (either an Owner or the Primary Owner) begins by archiving the tunnel and handles the steps assigned to the Owner. You, as the engineer who runs the stack, begin by saving the logs, take the remaining steps, and run the commands in each cluster and host. There is one gate: after the logs are saved, go further only for a tunnel that has been archived. The check of each tunnel is the exception and doesn't depend on archiving.